Who emits a span tells you which kind of Claude tracing it belongs to. Spans sent by the Claude API to your observability platform, for the model requests and tool uses it runs, are API tracing. Spans emitted inside your application by the Anthropic SDK, for the requests it sends and the tools its tool runner runs, are SDK tracing. Both trace Messages API requests, tool uses and Managed Agents sessions as part of one Claude Platform feature, OpenTelemetry.